The dataviz skill bundled with Claude Code was updated in version 2.1.314, released October 30, 2026. It began answering requests for donut and pie charts with ranked bars or with a segmented bar that prints its values. It also started advising that y-axis tick labels be printed in full under 10,000, and that horizontal tick labels be printed in full under a million where they fit.